**Q: What's "Specialized Access" in Anthropic's Cyber Verification Program, and who actually gets it?**

Specialized Access is one of three tiers in the Cyber Verification Program (CVP), which adjusts Claude's cyber safeguards for verified security professionals. It covers authorized pen testing and red teaming of critical infrastructure, along with research into the highest-severity techniques. The intended users are teams whose work requires authorized, high-risk offensive testing of critical systems, such as flight operating systems, power grids, and interbank transfer infrastructure. Individuals can't apply, since the tier is for organizations only. It is offered on Enterprise and API, with up to 25 approved users. Merely operating critical infrastructure doesn't qualify an organization for it.